To find out which AI agents exist in GoHighLevel, what each does and whether it is answering customers at the moment, a user needs a list with plain-word explanations. Such a list, covering Conversation AI chat and SMS bots, Voice AI phone agents and Agent Studio agents, is produced by the `show-ai-agents` skill in MakeBox's AI Agents for GoHighLevel plugin for Claude.